# Where tool definitions meet the prompt cache in the Claude API

Two optional properties determine how a tool definition relates to prompt caching in the Claude API, and they apply to separate groups of tools.

The first is `cache_control`. Attached to a definition in the `tools` array, it sets a prompt-cache breakpoint at that definition. Its availability is broad: server tools such as web search, client tools such as Bash, user-defined tools and the wait tool all accept it.

The second is `defer_loading`. A tool with `defer_loading: true` is excluded from the system prompt at the start and is loaded on demand, at the moment the tool search tool returns a `tool_reference` pointing to it. The wait tool (`wait_20261101`) is an exception and can't be deferred.

Deferred definitions are not part of the cached prefix, and two rules go with that. A deferred tool may not carry `cache_control`, so breakpoints are placed on tools that load up front. A deferred tool can also be loaded mid-conversation with no loss: the cache entry that already exists stays valid.

The client toolsets, `computer_toolset_20260801` and `browser_toolset_20260801`, split the two properties across levels. `cache_control` is written on the toolset entry, never in a member's settings. `defer_loading` is written for each member under `configs`, never on the entry, and all enabled members need the same value. When the members defer, the breakpoint belongs on some other, non-deferred tool, and the request needs a tool search tool that isn't itself deferred.

These toolsets are narrower in other ways too. They support neither `strict` nor `input_examples`, and `allowed_callers` on them can only be `["direct"]`.